An insurance-quote assistant is planning its cloud layout: a separate Google Cloud project for each broker network, plus several AWS accounts inherited from a contractor. The developer wants to know what could block connecting all of them for per-customer attribution of Claude requests.

That attribution uses user profiles. On Amazon Bedrock and Claude Models on Google Cloud (Google managed), each AWS account or Google Cloud project that sends user profile IDs is first linked to the organization that creates the profiles. The Verification Portal puts two limits on those links. It refuses an account or project that's already linked to another organization, which could affect the contractor's accounts. It also limits how many you can link, which matters for the one-project-per-network plan.

To move an existing link or to link more, contact your Anthropic account team. You can't unlink an account or project yourself, so choose the organization carefully first.